**Does deleting a session through the API wipe it everywhere? Self-hosted Claude Managed Agents, on Kubernetes.**

No. The delete takes the session and its history out of your database, but it leaves copies held elsewhere untouched. Examples include:

- Database backups
- Logs and traces that were exported
- Anything the agent wrote to a memory store

Kubernetes adds one more item to check: the session's `/workspace` volume can remain after the session is deleted. If your goal is to remove a session's data completely, treat the API call as one step and deal with each of those other locations separately.